**Is Sign in with Claude stable enough to build a production signup flow on?**

Plan for it to change. Signing in with Claude, the feature that lets people log in to your application with their Claude account, is a Beta Service. That means it is prerelease software, provided under your agreement with Anthropic (the Commercial Terms of Service, for example) together with the Service Specific Terms. During the beta, Anthropic can change its endpoints, its parameters and its behavior, and it might not be suitable for production use. The same status covers the flow in which new users sign up for your application while adding your connector in Claude.